**I just cloned commerce-agents and I'm a bit lost. Where does the core logic for the two agents actually live?**

Three directories in the anthropics/commerce-agents repository hold it. Anything that the shopping role and the merchant role share sits in `commerce-common/commerce_common/`, whose `__init__` lists the modules. The shopping agent's core is `shopping-agent/core/shopping_agent/`, which contains its types, `StorefrontBackend`, config, prompt, `tools/`, gates, enrichment and the executor. The merchant agent's core is `merchant-agent/core/merchant_agent/`. It holds the merchant equivalents of those pieces and adds two files, `changes.py` and `analysis.py`. To find a given piece, first ask whether both roles use it, which points to `commerce_common`, or only one does, which points to that role's core.